Reaching a development platform's services straight from the coding workflow is the purpose that one Claude marketplace listing gives for its plugin. Developers are the intended users, and the services in question are Catalyst services. The listing is Catalyst by Zoho, and although it appears in the Claude marketplace, its description uses the words "the Codex plugin" for the plugin.